**Does it matter where a person added the connector?**

One user adds a connector from a chat suggestion, and another adds it from the Connectors Directory. For the developer's authorization server, the two cases need no separate handling. In the beta of signing in with Claude, every place that shows the dialog box offering **Continue with Claude** produces the same message to that server, asking for access to the person's account. That uniform message is known as Claude's request.